Whether a Claude API turn includes thinking usually varies, since adaptive thinking has Claude determine request by request whether to reason before answering. A developer may still see thinking show up on nearly all turns, with only rare gaps. That is how Claude Fable 5.2 (`claude-fable-5-2`) behaves when effort, the control over how many tokens go into a response, is `high` or any higher level.